# How to add a claude.ai connector from Claude Code

Claude Code can add a remote MCP server to your claude.ai account from the terminal. Once added to the account, the server is called a connector.

**1. Check that the option is open to you.** You need to be signed in with claude.ai on a Pro, Max, Ultra, Team, or Enterprise plan. The `--web` option is also limited to eligible setups, so being on one of these plans is only part of the condition.

**2. Collect two values.** The command needs a name and the server's address, which begins with `https://`.

**3. Run the command.** Give the name and the address to this command in your terminal:

```
claude mcp add --web
```

**4. Finish on claude.ai.** The process ends on claude.ai rather than in the terminal. Usually Claude Code opens claude.ai in your browser. It may print a link instead, and following that link lets you complete the setup there.

**5. Use the connector in either product.** The new connector is held on your claude.ai account. Your Claude Code configuration is left as it was before you ran the command. The connector works in claude.ai, and it works in Claude Code as well.